**`Prober` in the Zoom Probe SDK**

`Prober` is what an app initializes at the start of the Zoom Probe SDK lifecycle. Diagnostics follow that initialization and run in stages. This order was confirmed by the Probe SDK validation notes in the partner-built Zoom plugin for Claude (GitHub repository anthropics/knowledge-work-plugins), which checked it against the sample repository `zoom/probesdk-web` and list it among the lifecycle and architecture patterns that the sample bears out.